# Troubleshooting Guide: Reading Failure Output from the Zoom Plugin's Linux Video SDK Bot

The Zoom plugin in the anthropics/knowledge-work-plugins GitHub repository has a Linux example bot that joins a Zoom Video SDK session. Its `BotDelegate` class reports trouble in three places.

**A line beginning `[ERROR] Error occurred:`** comes from `onError(ZoomVideoSDKErrors errorCode, int detailErrorCode)`, which always prints the error code and the detail code. Five codes add a second line:

| Error code | Printed hint |
|---|---|
| `ZoomVideoSDKErrors_Auth_Error` | Authentication failed - check JWT token |
| `ZoomVideoSDKErrors_Auth_Wrong_Key_or_Secret` | Wrong SDK key or secret |
| `ZoomVideoSDKErrors_Session_Join_Failed` | Failed to join session |
| `ZoomVideoSDKErrors_Session_Need_Password` | Session requires password |
| `ZoomVideoSDKErrors_Session_Password_Wrong` | Wrong session password |

**`[EVENT] Session requires password` or `[EVENT] Wrong session password`** comes from `onSessionNeedPassword` or `onSessionPasswordWrong`. Each is passed an `IZoomVideoSDKPasswordHandler* handler`, but as written the example just logs, because both responses are commented out. To act, enable one of them:

```cpp
// Supply or retry a password
handler->inputSessionPassword("correct-password");
// Or leave the session
handler->leaveSessionIgnorePassword();
```

**`Failed to start audio:` followed by a number** comes from `onSessionJoin()`, so the join itself succeeded. The bot obtained an `IZoomVideoSDKAudioHelper*` from `video_sdk_obj->getAudioHelper()` and called `audio->startAudio()`, and the result was something other than `ZoomVideoSDKErrors_Success`. The number printed is that result. In this branch the optional `audio->subscribe()` call for raw audio is skipped, since the example makes it only after audio has started successfully.